The logs of a bookshop assistant puzzled its developer. His stock lookup function ran when a shopper asked whether a title was on the shelf, but it stayed idle when someone asked who wrote Moby-Dick, requested a birthday poem, or said thanks.

That pattern is expected on the Claude API when `tool_choice` is `{"type": "auto"}`, the default setting that leaves the decision to the model. Claude Opus 5.6 (`claude-opus-5-6`) calls a tool when two things hold: the request maps to the capability in the tool's description, and the answer isn't already in context. It answers directly for stable knowledge (the author), creative tasks (the poem), and conversational turns (the thanks). A repeat question about the same title may also need no call, since the stock count is already in the conversation. His tool description should therefore state plainly what the lookup does.